`MantleClient`, imported as `Anthropic\Bedrock\MantleClient`, gives PHP code access to Claude in Amazon Bedrock on the `bedrock-mantle` endpoint. Its constructor takes the region as `awsRegion`. The method `$client->messages->create()` accepts three named arguments in this example, `model`, `maxTokens` and `messages`, and `array_find` locates the first block of type `text` in the reply.

```php
use Anthropic\Bedrock\MantleClient;

$client = new MantleClient(awsRegion: 'us-east-1');

$message = $client->messages->create(
    model: 'anthropic.claude-sonnet-5',
    maxTokens: 1024,
    messages: [
        ['role' => 'user', 'content' => 'Suggest a name for a bakery.'],
    ],
);

echo array_find($message->content, fn ($block) => $block->type === 'text')->text;
```